**`-c tunnel-client` versus `-c mcp-proxy`**

The `-c` flag separates the two log checks for a Claude Enterprise MCP tunnel on Kubernetes. Both share the namespace, the gateway label, `--prefix` and `--tail=-1`. Choosing `tunnel-client` gives the connection check:

```bash
kubectl -n mcp-tunnel logs -l app.kubernetes.io/component=gateway -c tunnel-client --prefix --tail=-1 |
  grep -E "relay authenticated|at capacity"
```

Choosing `mcp-proxy` gives the tool-call check, which adds `--since=2m` and has to run within 2 minutes of the call:

```bash
kubectl -n mcp-tunnel logs -l app.kubernetes.io/component=gateway \
  -c mcp-proxy --prefix --tail=-1 --since=2m | grep "request completed"
```